# Plan review: retiring a Claude for Government organization

A tenant administrator drafted this plan for an organization (a workspace of users and seats) that the agency no longer needs:

> 1. Add everyone to the replacement organization so they are in both for a while.
> 2. Delete the old organization on the Organizations page.
> 3. Afterward, copy its members' addresses and email them.
> 4. If anything goes wrong, reactivate it and everyone gets access back.

**Step 1 does not work as written.** In Claude for Government, a user is never in more than one organization at a time. People can be moved instead: a routing rule on the **Identity and access** page places people when they sign in or are provisioned, and it can also move people who are already in another organization.

**Step 2 is not available.** The Organizations page has no way to delete an organization. Contact Anthropic to have it deactivated.

**Step 3 is in the wrong order.** Clicking **Copy user email addresses** at the top of the Organizations page opens a list for the whole tenant and for each organization, but the list excludes deactivated users. Users still in an organization are deactivated along with it, so copy the addresses beforehand.

**Step 4 is not a dependable fallback.** Once the organization is deactivated, routing rules targeting it stop matching and its remaining users cannot sign in. A later reactivation of the organization does not necessarily reactivate them, which is a reason to move people out first.